Spend reporting by project, the basis for project tags in Claude Enterprise, covers these places where work happens:

- Chat in a project.
- The unified chat and Cowork experience in a project.
- A Cowork task on your computer, with Claude Desktop 3.6556.1 or later and one project picked for the task.
- The new version of projects (beta), with limits.
- Claude Code in the terminal or on desktop, only after its project is set. This requires Claude Code 2.1.305 or later (2.1.318 for the new version of projects), or Claude Desktop 3.6556.1 or later.